**Slow file access and changes that go unnoticed**

Marek, a front-end developer, keeps his repository inside the filesystem of his WSL 2 distribution, the Linux environment on his Windows PC. Whenever a tool running on Windows touches those files, everything drags, and the watcher that should notice saved changes misses them. He has been restarting things by hand.

Both symptoms have one cause. Working on a distribution's files from Windows goes through a network filesystem, which is slow and breaks file watching.

In Claude Code Desktop, the fix is a WSL session, meaning a Code tab session that runs inside the WSL 2 distribution where the files are. With the session on the Linux side, the slowness and the broken watching are both avoided. The deciding question is where the repository lives: when it is in the distribution's filesystem, as Marek's is, he should choose that distribution when he starts the session.